Imagine a release job whose version upload gets no response, so it lists the plugin's versions to see whether the files arrived. That listing is a read, as are the other checks on what a failed upload stored. When preparing the API key for such a job in the Claude Plugins API, grant it two things together: a read scope for the checks and `write:plugins`.